**Does rewinding a message stop the MCP task it started?**

*Q: I assumed that if I edit or rewind a message in Claude Code, any background MCP task it kicked off is gone too. Is that safe to assume?*

A: Not always. A background MCP task runs on an MCP (Model Context Protocol) server, and that server may not confirm the stop. Claude Code 2.1.359 (January 5, 2027) added a warning that the task may still be running when two things are true: you edited or rewound the message that started it, and its MCP server didn't confirm the stop. The warning was added for use outside the terminal. When it appears, treat the task as possibly still active rather than finished.